**Q: I assumed the right moment to subscribe to someone's video in the Zoom Video SDK for Windows is as soon as they join, so I do it in `onUserJoin`. Sometimes I get error 2, though. Is my assumption off?**

It is, according to the `video-sdk/windows` skill in the partner-built Zoom plugin for Claude. A participant's video may not be ready at the moment they join, so `onUserJoin` can be too early. The skill says to wait for the video status change callback, `onUserVideoStatusChanged`, and subscribe there instead. Its quick reference gives the same fix for "Video subscription returns error 2": move the subscription into `onUserVideoStatusChanged`. The skill's `examples/video-rendering.md` document covers this.